A developer of a warehouse inventory assistant gives Claude tools for looking up stock, each marked `strict: true`. A teammate reviewing the design knows the retention terms for schema-shaped JSON replies and asks whether these tool definitions fall under different ones.

They fall under the same terms. Strict tool use, which is turned on by setting `strict: true` on a tool, runs through the same grammar pipeline as structured outputs, the Claude Platform feature that makes responses follow a JSON schema. The zero data retention (ZDR) terms for structured outputs therefore extend to it.

Eligibility for ZDR is qualified. The assistant's prompts and Claude's outputs are not stored. Only the JSON schema is cached, and it stays for up to 24 hours since last use. Restrictions apply to Covered Models. The developer can describe both features with one retention note.